Having access to Claude usage and cost totals does not mean you also have access to per-event audit records, and the reverse holds too. Each kind of data comes from its own API family, with different keys and separate provisioning, because the families are built to answer different questions. Totals belong to the Claude Enterprise Analytics API and the Claude Code Analytics API, and event-level records belong to the Compliance API.